A developer maintains a comparison site that catalogs AI interfaces for other programmers. Each entry has a field for HIPAA status. For Claude's standard prompt-and-reply interface she left a question mark, because the forum posts she found disagreed with one another.

The interface in question is the Messages API on Claude Platform, and it is eligible for HIPAA readiness. Its HIPAA status is "Eligible," and the applicable endpoint is `/v1/messages`.

She should record this separately from zero data retention (ZDR), the other data-handling status of the Messages API. The ZDR status is also eligible, but it comes with a note that restrictions apply to Covered Models. The HIPAA status is stated as "Eligible" with no additional details attached. Her catalog entry can replace the question mark with "Eligible for HIPAA readiness, `/v1/messages`" and keep the ZDR caveat in its own field.